With one specific question such as "what's our seat utilization rate" and no wish to navigate a dashboard, a Claude Enterprise admin can simply ask in words and get back a chart and brief summary from Claude. The same approach suits exploring trends through fast back-and-forth. State a date range in the question to look beyond the default 30-day period, and expect data that is updated once a day. The feature is Analytics chat.